Elena is estimating the running cost of moderating a high volume of product reviews. Her draft assumes that a model must reinterpret the whole policy for every review and that several prompts will need tuning.

The pipeline in the Claude Cookbook guide "Content policy enforcement with Claude" is built differently. Compilation, where Claude turns policy prose into JSON rules, runs once per policy change. Extraction, where Claude fills typed fields, is the one call per piece of content. The rule engine calls no model. At volume there is exactly one prompt to optimize, the extraction prompt. With the guide's Python helpers:

```python
# once per policy change
doc, attempts_ = compile_policies(dom["policies"], dom["schema"], dom["context"])

# once per piece of content
f = extract_fields(s["submission"], dom["schema"], doc.get("derived_fields", {}))
v = evaluate(doc["rules"], f, s["context"])  # no model call
```